**Monthly spend limit** is the Claude Console setting, at `platform.claude.com/spending/spend-limits`, with which an Admin-role user on Claude Platform on AWS caps spending below the usage tier's cap. Amounts are in US dollars at list prices. Click **Set limit** or **Adjust limit** next to it, either under **Organization limit** or, after selecting a workspace from the dropdown menu, under **Workspace limits**. At least one email recipient is required. An address in **Email recipients** under **Organization limit** covers both kinds of limit, while one under **Workspace limits** is enough for a workspace limit.